**Is `bedrock:InvokeModel` alone enough for a self-hosted Claude Managed Agents server to call Claude on Amazon Bedrock?**

It isn't. With `inference.provider: bedrock`, the AWS identity that a self-hosted Claude Managed Agents server signs its calls with needs two invoke permissions: `bedrock:InvokeModel` and `bedrock:InvokeModelWithResponseStream`. Grant both on the models you use and on the inference profiles you use. Profiles matter because the server, by default, prefixes each model ID with `us.anthropic.`, which names a cross-region inference profile.

Permissions are only part of the setup. The models you use must also be enabled in the AWS account. Separately, the server needs `bedrock:ListFoundationModels` and `bedrock:ListInferenceProfiles` on resource `*` to read Bedrock's model lists, unless `inference.list_models` is `false`.